The email address typed in during Claude Platform on AWS account setup matters again when an organization enables HIPAA readiness. If that address is with a public email provider, no second address can be added for a copy. Otherwise, a single extra address from the same domain may be supplied, and this must happen ahead of acceptance. What Anthropic emails to these addresses is the record that the organization accepted Anthropic's Business Associate Agreement (BAA), though a customer-managed encryption key on any workspace might prevent the email.